**Keeping audio setup apart from the join in the Zoom Video SDK for Windows**

Better reliability and error handling are the reasons the Zoom plugin's video-sdk/windows skill gives for splitting the session join from audio initialization, a pattern it says appears in every official Zoom sample. The application joins muted and without audio, using `session_context.audioOption.connect = false` and `session_context.audioOption.mute = true`. Once the SDK calls `onSessionJoin()`, it fetches the audio helper and connects by calling `startAudio()` on `IZoomVideoSDKAudioHelper`.

```cpp
void onSessionJoin() override {
    IZoomVideoSDKAudioHelper* audioHelper = video_sdk_obj->getAudioHelper();
    if (audioHelper) {
        audioHelper->startAudio();  // Connect now
    }
}
```